**Q: We've settled on a workflow pattern for our agents. What else needs thinking through before we build it?**

Three things, according to Anthropic's "Common workflow patterns for AI agents—and when to use them" (March 5, 2026). Failure handling comes first: define fallback behavior and retry logic for each step. Next are latency and cost constraints, which determine how many agents you can run and how many iterations you can afford. Last is measuring improvement: set a baseline with a single agent, so that you can tell whether the sequential, parallel or evaluator-optimizer workflow you chose actually helps.